**Briefing: cost, payment and approval in the WeInc connector**

WeInc is a connector that creates and publishes websites from a Claude chat. This briefing sets out what it needs from a user and where money does and does not move.

**Account.** A WeInc account is required. It is free to create at my.we.inc, and one sign-in is enough.

**Building and editing.** WeInc states that making sites and changing them is free.

**Going live.** WeInc also states that Claude asks the user before anything goes live.

**Domains.** No purchase happens in the chat. A user can find out whether a domain name is free and what its yearly cost is. Someone who owns a domain already can connect it: Claude names the single setting to change with the seller of the domain, then checks when the site is live there.

**Bookings.** A site can carry an online booking section built from its services and opening hours, and no payment is taken through it. The owner gets an email for each booking. The visitor who booked is sent a confirmation and a reminder.

**Tools.** The connector gives Claude these 18 tools: `add_item`, `browse_styles`, `check_domain`, `contact_button`, `create_website`, `edit_website`, `import_page`, `add_booking`, `connect_domain`, `my_websites`, `publish_website`, `read_website`, `request_change`, `search_check`, `site_qr`, `start_website`, `website_details` and `website_enquiries`.